Enforcing single sign-on (SSO) on a Claude for Education account does not take earlier accounts away from users who are added to the university's SSO application. If such a user already has a Free, Pro, or Team account under their university email, they maintain access to it. This holds for added users specifically; users left out of the SSO application are treated differently and can lose access.